**Three surprises in a comparison run and how to file them**

Today's Security posture run (Compliance API) turns up three oddities. One control comes back `not_evaluated`: skip it, as you would `descriptive` or `not_applicable`, and do not count this run for it. Another control has stored activities but no entry in the response: report exactly that, and never mark it `passed`. Finally, an activity carries an `action` other than `attested`, `changed`, `renewed`, `cleared`, or `lapsed`: drop it from the whole check and flag the new value for review a single time. These are the daily check's set-aside rules.